While tidying her cloud account, an infrastructure lead named Nadia plans to switch off older models. Her security scan workflow already points its mid-size model setting at a 5.5 model, so she assumes the previous version can go.

It has to stay. In the Claude Security Plugin's GitHub Action on a cloud provider, Claude Sonnet 5 has two jobs: it runs supporting steps, and it runs auto mode's classifier, the component that checks the scan's commands. The input for it is `default_sonnet_model`, but the classifier needs Sonnet 5 even if that input names a 5.5 model.

Nadia therefore keeps Claude Sonnet 5 enabled in the account, whatever the input says. In the plugin's Google Cloud sample, the input names it directly:

```yaml
          default_sonnet_model: claude-sonnet-5
```

Sonnet 5 is one of three models the account must serve, with Claude Fable 5.2 and Claude Opus 4.8.